Is automatic tool execution limited to Opus and Sonnet? It is not. Two Haiku models (`claude-haiku-4-5-20251001`, `claude-haiku-5-5`), four Mythos models (`claude-mythos-preview`, `claude-mythos-5`, `claude-mythos-5-1`, `claude-mythos-5-2`), and three Fable models (`claude-fable-5`, `claude-fable-5-1`, `claude-fable-5-2`) can also have their tool calls run by an Anthropic SDK. The feature that supports them is the SDK tool runner, which is in beta.